**Storing the current directory in a variable and then deleting it**

A command like `D=$(pwd); rm -rf "$D"` may end up removing your working directory, and one that fills the variable from `$(git rev-parse --show-toplevel)` may end up removing the repository root. Putting the path in a variable doesn't hide it from Claude Code. When a single command assigns a variable from a substitution that prints a directory and then passes that variable to `rm` or `rmdir`, Claude Code counts it as a critical-path removal, a deletion aimed at a directory it protects.